**Finding out what a Claude connector supports**

*Q: Before I link a tool to Claude, how do I check whether it can write to my data or only read it? And what if my tool isn't listed anywhere?*

Look it up in the Connectors Directory, the catalog of connectors that link Claude to apps and services. Every connector there has its own page covering its use cases, its read/write capabilities and its availability. The directory can be browsed on Claude, on Claude Desktop, and in Claude for iOS and Android.

A missing listing doesn't rule your tool out. You can add a custom connector, or connect Claude to any service that supports MCP, the open standard for this kind of connection.